**Q: So the Claude.ai analysis tool is what taught Claude to write code, correct?**

Not quite. Anthropic noted in its October 24, 2024 announcement that Claude could always write code. What the analysis tool changed was execution: Claude could now run that code, in JavaScript, within Claude.ai to support all types of analysis tasks. Anthropic claimed a specific benefit from this. With the analysis tool, it said, users get answers that are "not just well-reasoned, but are mathematically precise and reproducible." The announcement, which cited Claude 3.5 Sonnet's coding and data skills, located the novelty in running code and not in writing it.